"I added the header and nothing changed," a developer writes in team chat. His concert-ticketing agent runs on Claude Haiku 4.5 through the Messages API. It checks seat availability, then goes straight to the pricing tool with no reasoning in between, even though each request carries `interleaved-thinking-2025-05-14`.

He is after interleaved thinking, where Claude reasons about a tool result before its next call or its answer. On Claude Haiku 4.5, and likewise on Claude Opus 4.5, the header supplies only half of what is needed. These two models interleave only when the request uses extended thinking as well as the beta. His requests never turned extended thinking on, which explains the symptom.

The fix is to use both together: extended thinking plus the `interleaved-thinking-2025-05-14` header. Extended thinking is deprecated, which he should note in the project's plans.